`could not determine the organization and workspace` is a harmless warning when the `ant` CLI points at a self-hosted Claude Managed Agents server. It shows up together with a `404` error at the start of a command such as this one:

```bash
ant apply --yes quickstart-agent.md
```

On your own server this output is expected. After printing it, `ant apply` carries on and creates the agent that the Markdown file describes.